Code ownership, meaning who owns the code being changed, is something a prompt for Claude Fable 5.2 should state. Anthropic tested the model on small coding tasks with prompts that were silent on ownership and saw two tendencies. The model added to the structure that already existed, and when it noticed problems near its task, it reported them instead of fixing them. Review this point in any coding prompt carried over to Claude Fable 5.2.